**Headers that stay the same across platforms when listing vaults**

Moving a vault listing from the Claude API to Claude Platform on AWS or to Google Cloud (Anthropic managed) changes the URL and the authentication, yet two headers are identical in Anthropic's example call for each platform. One carries the version `2026-10-21` and is named `anthropic-version`. The other carries `managed-agents-2026-04-01` and is named `anthropic-beta`. The operation in all three cases is List Vaults, the beta endpoint `GET /v1/vaults`.

```
anthropic-version: 2026-10-21
anthropic-beta: managed-agents-2026-04-01
```